**`"bedrock-2023-05-31"` as a version header value in Rust**

`"bedrock-2023-05-31"` is the value that the Claude API Rust SDK needs in the `anthropic-version` header when a call goes to Claude 4.6 or an earlier model on Amazon Bedrock. It is added to the individual call:

```rust
.header("anthropic-version", "bedrock-2023-05-31")
```

One exception applies: a client from the `bedrock_mantle` module takes `"2023-06-01"` as the value. Setting this header is the route for these models because the Rust SDK has no older release that a project could pin.